**Q: My app already defines a custom tool called `wait`. If I add `computer_toolset_20260801` to the same Claude API request, do I have to rename it?**

No. A custom tool can share a name with a member of the computer use toolset, provided your router tells them apart. The field that marks a `tool_use` block as a computer action is `toolset_name`, so dispatch on the pair (`toolset_name`, `name`). This Python sketch treats each block as parsed JSON:

```python
pair = (block.get("toolset_name"), block["name"])
if pair == ("computer", "wait"):
    ...  # computer use member
```

The pair matters even without a collision today, because a later toolset version can add members. Matching on `name` alone could then send a computer action to one of your own tools.